Getting a client ID for Claude account login means registering the product with Claude Platform. Consider a travel-booking company with a website and a connector in Claude: it registers once, and the site and the connector share the result. The company must also have a Claude Console organization, and that organization has to be on the first-party Claude API (`api.anthropic.com`). The shared registration is the OAuth app for signing in with Claude, a feature that is in beta.